**Q: Since it's only a spreadsheet, I figure crm-autopilot lets Claude change a deal's stage or value on its own, unlike with HubSpot. True?**

False. The crm-autopilot skill in Anthropic's Small Business plugin tells Claude to maintain the lightweight CRM, its tracker for owners without a CRM, identically to the HubSpot path, with the same modes, approval gates and rules. Claude is to propose field changes and never write stage or value without approval.

The rest of the upkeep also matches HubSpot. The skill instructs Claude to log activity from email, calendar and transcripts, update the Last contact and Last activity columns automatically, draft follow-ups on deals that have gone quiet, and keep the queue of deals needing a next step current.